**The cleanup command to avoid after a failed install**

When `helm install` fails partway through reinstalling the sandbox chart of self-hosted Claude Managed Agents on GKE, the way forward is to find the cause, fix it, and repeat the reinstall: delete the sandbox templates, warm pools, and Helm history again, install, and restart the deployments. A failure whose sole conflict is `.spec.replicas` is retried with `--force-conflicts` on the install. Wiping the release to start clean is the wrong move, because the sandboxes would lose their network policies. The command that does this damage is `helm uninstall`.